**`effort` on `SDKSystemMessage`**

`effort` is an optional field of `SDKSystemMessage`, the TypeScript Agent SDK's system initialization message, and requires Agent SDK v0.3.234 or later. It holds the effort level set for the session's next turn, or `null` when Claude Code sends no level. Its audience is limited: Claude Code fills it in only on the init message sent to Remote Control clients, and leaves it off the init message that your own application reads.

```typescript
effort?: "low" | "medium" | "high" | "xhigh" | "max" | null;
```